Claude Fable 5.1 calls for a particular delivery of the parallel-tool-calls instruction when it runs in long agent loops. That instruction is the prompt telling the model to make independent tool calls at the same time and dependent ones in sequence. For this model in a long loop, send it as a turn-scoped system message, and send it again after each round of tool results comes back.